**`outputStyle` for a custom style in a Remote Control session**

The `outputStyle` setting in a project's `.claude/settings.local.json` is one way to apply a custom output style to a Claude Code session you access over Remote Control, from the mobile app or web. It is needed because `/output-style` selects only built-in styles on that connection. The other way is to run `/output-style <style>` at the session's own terminal, if the session has one.

```json
{ "outputStyle": "<style>" }
```